**Annotated sketch: the per-case wrapper in a Python eval runner for a Claude app**

An eval runner sends each test case through a Claude-powered app and records the outcome. The Python outline below shows the wrapper around one case. Apart from `asyncio.Semaphore`, every name is a placeholder for code the developer writes.

```python
import asyncio

sem = asyncio.Semaphore(MAX_IN_FLIGHT)

async def run_case(case, rep):
    async with sem:
        attempt = await run_with_ceiling(case, rep)
    if attempt.scorable:
        append_result_row(attempt)
    else:
        append_error_row(attempt)
```

**`MAX_IN_FLIGHT`** bounds concurrent requests and should sit near the account's rate limit. Concurrency brings a full pass down from hours to minutes, and that turnaround is what makes it practical to iterate on the result.

**`run_with_ceiling`** enforces a hard limit on the case's total wall-clock time. It must not depend on whether the stream looks alive. A streaming connection that has hung can send keepalives forever and so defeat any timer based on inactivity, and only a limit on total time reliably hands the semaphore slot back.

**`attempt`** includes its retry count. Storing that count lets anyone compare attempts run with attempts scored from the data, without waiting for the bill to reveal the gap.

**`append_error_row`** writes to the errors sidecar, the file for attempts that produced nothing scorable. When the model call did complete, the row carries that attempt's `model` and `usage`, and the usage is added to the run's spend total. A call that was billed and then failed still counts as spend.